The resolved-address check in Anthropic Sandbox Runtime (srt) filters the addresses an allowed hostname resolves to, and when none survives, the connection is refused like any other policy denial. HTTP and CONNECT requests get `403` with `X-Proxy-Error: blocked-by-sandbox-runtime` and the reason in the body; a CONNECT also gets the reason as the status phrase. SOCKS clients get "connection not allowed by ruleset". The violation store records a line naming the class of address, while the address itself appears only in the debug log.

```
deny network-outbound host:port (resolved to a loopback address)
```